The Planday integration for Claude, offered in early access, has a pair of tools for each of three areas beyond shifts. Absence is covered by `list_absence_accounts` and `list_absence_policies`. Working-time rules are covered by `list_working_time_rules` and `get_working_time_rule`. Staff lookups rely on `list_employees` and `list_departments`. These six are part of the integration's 12 tools.